**Q: Is there one setting that quiets Claude Code's optional network calls, and what do I lose by using it?**

Give the environment variable `CLAUDE_CODE_DISABLE_NONESSENTIAL_TRAFFIC` any non-empty value, such as `1`. Claude Code then disables:

- auto-updates
- telemetry and error reporting
- the `/feedback` command and Claude-drafted feedback
- release notes
- PR and MR status badge checks
- availability checks, such as the fast mode check

The larger side effect is that feature-flag fetching also stops, so Remote Control and the other features that need feature-flag fetching become unavailable. Background runs of plugin `command` sources stop too. Official plugin marketplace auto-install and gateway model discovery aren't affected. A value of `0` or `false` still disables the traffic; unset the variable to allow it again.